Marco sells cycling gear online and has a notebook holding thirty ideas for raising sales. He has time for perhaps one this month. More suggestions would not help him, because his problem is choosing among them and then knowing whether the choice worked.

Marketing Brain - SaaS, eCommerce & Sales, a plugin published by Poptin in the Claude marketplace, describes an outcome that matches this need. According to Poptin's listing, a user will "Leave with one priority, what to skip, and a test you can measure." The promise has three parts: a single thing to do first, the things to leave aside, and a measurable test. For Marco, that would mean one item to work on this month, ideas he can set down, and a way to check the result. The description of this outcome is Poptin's own claim about its plugin.